**Comparison: SCVI and SCANVI query mapping with scArches**

The scvi-tools skill in the bio-research plugin of Anthropic's knowledge-work-plugins repository gives two scArches workflows for mapping a new dataset (the query) onto a pre-trained reference model. Its guide, `scarches_mapping.md`, uses SCVI to embed query cells and SCANVI to transfer cell type labels as well.

Both workflows keep raw counts in a layer with `adata_query.layers["counts"] = adata_query.X.copy()`. Each then calls its own class's `prepare_query_anndata`; in the SCVI workflow, `scvi.model.SCVI.prepare_query_anndata(adata_query, reference_model)` aligns the query data structure to match the reference.

| | SCVI workflow | SCANVI workflow |
|---|---|---|
| Reference | Trained with scvi-tools | scANVI model trained with labels |
| `max_epochs` | 200 | 100 |
| `plan_kwargs` | `{"weight_decay": 0.0}` | `{"weight_decay": 0.0}` |
| Latent representation stored in | `obsm["X_scVI"]` | `obsm["X_scANVI"]` |

For SCVI, the guide explains zero weight decay as less regularization for fine-tuning, and it checks training by plotting `query_model.history['elbo_train']`. After fine-tuning, query cells are embedded in the same latent space as the reference and then plotted:

```python
adata_query.obsm["X_scVI"] = query_model.get_latent_representation()
sc.pp.neighbors(adata_query, use_rep="X_scVI")
sc.tl.umap(adata_query)
sc.pl.umap(adata_query, color=['cell_type', 'batch'])
```

The SCANVI workflow adds predictions. Here `query_scanvi` is the fine-tuned query model:

```python
predictions = query_scanvi.predict()
soft_predictions = query_scanvi.predict(soft=True)
adata_query.obs["prediction_confidence"] = soft_predictions.max(axis=1)
```

The first call returns predicted cell type labels. With `soft=True`, the method returns prediction probabilities instead, and the highest probability in each row serves as a per-cell confidence score.